**The reason for the prefix check**

The prefix check on Claude Platform models with preserved thinking rests on what a thinking block is about. Each block's reasoning concerns exactly the content that came before it: `system`, `tools`, and every earlier message. The check is similar to prompt caching, with a difference in consequence. In prompt caching a change only misses the cache, while under the prefix check a change makes the thinking after it invalid.